To call Claude Fable 5 or another Covered Model from an application while staying under Anthropic's Business Associate Agreement (BAA), the API traffic needs a configuration that is both BAA-covered and on standard retention, since Covered Models require 30-day data retention. That configuration is a HIPAA-ready API organization, arranged by contacting the Anthropic account team. Its coverage does not extend to Claude Code, which is not an Eligible Service under the BAA when run on this kind of organization.